**Q: next-steps uses both `$.prompt.fill` and `$.prompt.suggest`. What's the difference?**

The two calls handle different moments in the next-steps plugin, which lives in anthropics/claude-plugins-community and suggests up to three next prompts after each turn. When you press a suggestion, the plugin calls `$.prompt.fill`, and that prompt is written into the prompt box as a draft. The top suggestion is passed to `$.prompt.suggest`; for the user, that top suggestion shows as dim ghost text in the box, which Tab accepts. Neither call sends anything, since the plugin never submits a prompt on its own and leaves pressing Enter to you.